Three kinds of content can turn up in a streamed Claude reply: text, thinking blocks and tool use. An application that treats them differently has to tell them apart while the Claude API stream is running. With the Anthropic Python SDK it opens `client.messages.stream(...)`, loops over the stream object itself to receive events, and picks a branch by reading `event.type`, for example `"content_block_start"` or `"content_block_delta"`.

```python
with client.messages.stream(
    model="claude-opus-5-6",
    max_tokens=64000,
    messages=[{"role": "user", "content": "Compare two sorting methods"}]
) as stream:
    for event in stream:
        if event.type == "content_block_delta" and event.delta.type == "text_delta":
            print(event.delta.text, end="", flush=True)
```